**Should `repos_removed` and `repo_ids_removed` always line up in Claude Tag Bundle events? My validation assumes a name for every ID.**

Drop that check. In the `github_access_changes` field of `ccr_agent_proxy_profile_updated`, removed repositories appear only by GitHub ID in either of these cases:

1. The change was made with the API, and your organization stores data outside the US. Both conditions must hold.
2. Your organization uses a customer-managed encryption key, might use one, or couldn't be checked for one.

Treat the ID as the key and the name as optional. IDs are the safer choice in every Activity Feed item anyway, because a repository name can be out of date. The Claude Tag API is a beta feature for Claude Enterprise organizations only.